**Q: Why didn't my portfolio review automatically show how the proposed allocation would have performed against the current one?**

In the portfolio-rebalance-review skill of Claude for Financial Advisors, that performance comparison is Step 4b, and it runs only when the advisor asks for it. The close of the review (Step 6) offers it, and Step 4b runs in the same session if the advisor accepts. Once declined, it is not offered a second time.

The skill's reason is that the comparison requires saving the proposal, and saving a draft plan under the client's name before the advisor has weighed it reads as the recommended path. The allocation Before / After comparison in the drift analysis is different: it is Step 4's own arithmetic, needs no saved book, and is written either way.